**Which Claude clients lose Text Completions with API version `2026-10-21`, and what do I call instead?**

Five of them drop it: the TypeScript, Go, Java and Ruby SDKs, plus the `ant` command-line tool. Text Completions is the legacy API, and newer models and features don't support it. Its replacement is the Messages API, which takes a list of messages with a role and content. Without an SDK, a Messages request on the new version looks like this:

```bash
curl https://api.anthropic.com/v1/messages \
  -H "x-api-key: $ANTHROPIC_API_KEY" \
  -H "anthropic-version: 2026-10-21" \
  -H "content-type: application/json" \
  -d '{
    "model": "claude-opus-5-6",
    "max_tokens": 1024,
    "messages": [{"role": "user", "content": "Hello, Claude"}]
  }'
```

If you use one of those four SDKs or the CLI, port any Text Completions calls to Messages as part of the upgrade.